**Message threads fix most of `thinking`**

`thread` ties a Claude API request to a message thread, and the thread holds its `thinking` configuration fixed. Two fields are exempt. One is `display`, which selects the text that thinking blocks hold. The other is `block_binding`, part of preserved thinking, which needs the `thinking-binding-controls-2026-08-01` beta. The rest, including `type`, stays as it is for the thread.